**Joining on `session.id` to estimate Claude Code commits per model**

`session.id`, the per-session identifier in Claude Code's OpenTelemetry data, is the join key for estimating how many commits each model produced. Join commit data against the token or cost metrics on that attribute. The result is only an approximation, since a single session can span multiple models. Before joining, keep only the token or cost rows whose `query_source` is `"main"`. Without that filter, auxiliary and subagent requests can credit the session's commits to a model that didn't make them.